**Q: I'm on `Anthropic.Foundry` 0.8.0 and my app already has OpenTelemetry set up, but I see no spans from the Anthropic SDK. What am I missing?**

Most likely the source registration. When version 0.8.0 of the Anthropic C# SDK's Foundry package added native OpenTelemetry tracing on 2026-10-14, the way to receive the SDK's spans was to add its source to your tracer provider. The source name, including the trailing asterisk, is:

```
com.anthropic.sdk.csharp*
```

If that source is registered and spans are still absent, confirm that tracing wasn't switched off. In 0.8.0 it could be disabled by initializing the client with `OpenTelemetry = false` or by setting `ANTHROPIC_OPEN_TELEMETRY=false`.